**I got `oidc_discovery_url` from somewhere in SWA. Is that whole string my issuer URL for Claude?**

Not quite: the issuer URL is that value with `/.well-known/openid-configuration` removed from the end.

To fetch it for Claude's Workload Identity Federation, request your Idira Secure Workload Access (SWA) trust domain from the Secrets Manager API. Replace `acme` with your tenant subdomain and `prod.example.com` with your trust domain name, and set `TOKEN` to a Secrets Manager access token:

```bash
curl -sS "https://acme.secretsmgr.cyberark.cloud/api/swa/trust-domains/prod.example.com" \
  -H "Authorization: Token token=\"$TOKEN\"" \
  -H "Accept: application/x.secretsmgr.v2+json"
```

The value sits at `jwt.discovery_endpoints.oidc_discovery_url` in the response. If it reads `https://acme.secretsmgr.cyberark.cloud/api/swa/trust-domains/prod.example.com/.well-known/openid-configuration`, the issuer URL is `https://acme.secretsmgr.cyberark.cloud/api/swa/trust-domains/prod.example.com`.